A network secret is an API key or token that you store on a Claude Code cloud environment so that Claude can call the matching API. Storage is outside the session's VM. After a request leaves the VM, Anthropic's agent proxy adds the key if the request goes to one of the hosts you listed. Sessions can use the key, and they can also read it when the API repeats it in a response. For that reason, save a narrowly scoped key.